To find out if a Claude model takes PDF or image content blocks, look at `pdf_input` and `image_input`. Strict tool schemas, JSON mode and structured output fall under `structured_outputs`. Available reasoning_effort levels are under `effort`, supported thinking type configurations under `thinking`, and context management strategies under `context_management`. Citation generation maps to `citations` and the Batch API to `batch`. All of these keys belong to each item's `capabilities` object in the `anthropic_models` data source of the Anthropic Terraform provider.

```hcl
data "anthropic_models" "features" {}

output "batch_models" {
  value = [for m in data.anthropic_models.features.items : m.id if m.capabilities.batch.supported]
}
```